Twelve Slack channels at a regional grocery chain are due to move under Terraform, and nobody remembers which of them already have Claude configured. The developer's plan is to write a block for each and apply them all.

One check comes first. Before adding an `anthropic_beta_claude_tag_slack_channel` resource from Anthropic's Terraform provider, look the channel up with the Claude Tag API, which is in beta for Claude Enterprise organizations only. The result sorts the channels into two groups:

- **Not returned:** add the resource.
- **Returned:** the channel is already set up. Import it, or write out each setting worth keeping.

The second group carries the risk. On a channel that is already set up, the first apply clears every stored setting missing from `settings`. Those values can't be restored, and clearing them can switch Claude on or off in the channel.